**Q: Weird one: I ran `/resume` in Claude Code to open another conversation and Remote Control cut out. Is that a bug?**

Probably not. Remote Control, which connects your local Claude Code session to claude.ai/code and the Claude app, disconnects on purpose when `/resume` or `/teleport` opens another conversation and the connected session has a share link. It does the same when Claude Code can't check whether a share link exists. Without the disconnect, people holding the link would see the conversation you just opened.

To connect the new conversation, run this in your terminal:

```text
/remote-control
```

The share link check requires Claude Code v2.1.324 or later.